Maya, a second-year analyst, has been told to prepare a short company snapshot for tomorrow's pitch book, and she wants something denser and more polished than a few bullet points pasted onto a slide. Bankers call this kind of company profile a strip profile. Anthropic's GitHub repository anthropics/financial-services has an investment-banking plugin with a skill for exactly this job, named fsi-strip-profile. The skill creates investment banking strip profiles for pitch books, deal materials and client presentations. Its output is 1-4 information-dense slides built with quadrant layouts, charts and tables. For Maya, that range means the skill covers a single page about the company as well as a short set of slides, depending on what her pitch book needs.